Computer use tools are Anthropic-defined tools that were added to the Claude API on October 22, 2024. At launch they were intended for use with the new Claude Sonnet 3.5, an upgraded version of Claude Sonnet 3.5 that became available on the Claude API the same day.